**How to set and track the expiration of a Claude Developer API key**

A Developer API key, the Claude Console secret sent with each request to Claude, gets its expiration once, at creation. Plan the lifetime first, because it can't be edited later.

1. Open the API keys page of the Claude Console at `platform.claude.com/keys/api-keys` and start creating the key.
2. Choose an expiration. The presets are 3 hours, 1 day, 7 days, and 30 days. You can instead enter a custom date and time, or choose **Never**, which is intended for keys that you hold in a secrets manager and rotate on your own.
3. Expect fewer options if your organization has a maximum expiration policy. The Console then caps both presets and custom dates at that maximum, and **Never** is not offered.
4. Decide how you will notice the deadline. Anthropic emails the key's creator ahead of expiry when the key lasts at least 3 days, so the 7-day and 30-day presets qualify while the 3-hour and 1-day presets fall below the threshold.
5. Check dates directly. The API keys table in the Console shows each key's expiration, and the Admin API, which manages an organization, returns `expires_at` for each key on List API Keys and Retrieve API Key.
6. Create the replacement and switch over before the date arrives.

If the date passes first, requests that carry the old key fail with a 401 `authentication_error`. Deleting is the only action left for an expired key, since it can't be turned back on. Access returns when you create a new key and use it.